**Q: Our plan is to point an Enterprise Frontier Safeguards workspace at a throwaway bucket, then delete the destination and swap in the real one. Any catch on Claude Models on Google Cloud (Anthropic managed)?**

There's a big one. As soon as a workspace uses your bucket, that bucket becomes tied to the organization, and its storage destination can no longer be deleted. Plan as though the tie is permanent, and choose the bucket you intend to keep before turning on Enterprise Frontier Safeguards (EFS, in beta). Should you need to move to a different bucket later, ask your Anthropic account team first. The same goes for a rejection: when the Claude Console refuses your bucket, talk to the account team before connecting a replacement.